**Enterprise Frontier Safeguards with storage that the customer holds**

Enterprise Frontier Safeguards (EFS) on Claude Platform supports an arrangement in which your customer holds their own bucket. The work is split between two parties. Your organization registers the bucket, which is either an Amazon S3 bucket or a Google Cloud Storage bucket. The customer creates that bucket, along with any key. Once those steps are done, your organization links a workspace to the customer.